A `multiagent_20261001` block in Claude Managed Agents (beta) holds three independent settings: `advisor` (a model to consult), `subagents` (delegation) and `workflows` (background multi-agent runs). Creating an agent with only `advisor` set leaves the other two at their defaults, which are enabled. The agent can then also delegate to inline agents, ones it defines itself, and start workflow runs. Setting both `subagents` and `workflows` to `{"type": "disabled"}` removes those abilities. Amazon Bedrock doesn't accept this block type.